Hana, a platform administrator, is tuning the approval rules for her team's repository during a trial period in which the check normally ends neutral. She edits the rules in a pull request and is surprised when the check fails.

This is expected behavior for Claude Approvals, the GitHub check that follows the policy file `.claude/approvals.yml`. In observe mode the **Claude Approvals** check usually ends neutral, which GitHub counts as passing, but pull requests that change a policy or classifier file are treated differently. On those, the check can wait for one person, who can be the author, and it fails if the change breaks one of those files. Hana's edit broke the policy file, so she corrects it and pushes.

A second exception concerns the default branch: if the policy file there can't be used, the check fails until someone fixes that file, even in observe mode.